**Q: We're about to start planning features with Claude before we generate code. What does the CodeRabbit team recommend?**

Anthropic's May 27, 2026 article on CodeRabbit lists four practices from the team. First, be explicit in your specifications to the AI, and also define what you want in the MPP (maximum possible product). Second, ask Claude what is missing and whether any parts of the plan are implicit assumptions instead of explicit specifications. Third, have Claude help identify workflows and edge cases that you may not have taken into account. Fourth, to know that output matches intent before rollout, create a record of work, which is a chronicle of planning artifacts that is saved and reused.